"Building with the Claude API" on Claude Academy goes into four of Claude's extended features: extended thinking mode, image analysis, PDF processing and citation generation. Alongside them, the course teaches how to implement prompt caching strategies, whose purpose is to optimize API usage and reduce latency. The course is written for software engineers who use the Claude API in production applications.